Before a planning meeting, a product manager usually spends an afternoon with twenty browser tabs and his company's internal tools, then stitches notes and links into a summary.

**Research**, part of Unified Claude in Claude Desktop on third-party platforms (3P), handles this kind of job in version 20.24353.0 or later. He opens the **+** menu of the message box, turns on **Research**, and types his question. Claude searches the web and his connectors, then writes a report with sources.

The cost deserves attention. A single message with **Research** on can take dozens of requests to the organization's inference provider, and those requests count toward his token limit. For a quick question that needs no sourced report, he leaves the option off.